**How Claude Code handles MCP servers after versions 2.1.296 and 2.1.299**

Claude Code, Anthropic's agentic coding tool, reaches outside tools through MCP (Model Context Protocol) servers. Two releases changed how servers are named in rules, how much of their text Claude sees, and which protocol version some connectors negotiate.

*Naming.* An allow rule grants permission to a server's tools. Since 2.1.299, such a rule reaches only the server it names. The rule `mcp__a` no longer allows a server named `a__b` or one named `a_`. Rules are written with the server's whole normalized name:

```
mcp__<server>__*
```

An agent's `tools:` list follows the same principle and takes only the named server's tools. A server whose name contains `__` is listed as `mcp__<whole name>__*`, so the server `a__b` appears as `mcp__a__b__*`.

*Description length.* Servers supply tool descriptions and server instructions for Claude to read. Version 2.1.296 raised the default limit from 2,048 to 4,096 characters, both for tool descriptions sent up front and for server instructions. Version 2.1.299 added an exception: descriptions and instructions from Anthropic's first-party MCP servers at `api.anthropic.com` reach Claude in full and are no longer cut at 4,096 characters.

*Protocol version.* As of 2.1.299, the MCP connectors of cloud sessions and of Remote Control negotiate protocol version 2026-07-28 by default on installs that fetch no flags. One setting opts out:

```
MCP_PROTOCOL_NEGOTIATION=legacy
```